Voice dictation in VS Code was changed in Claude Code 2.1.332 so that the microphone can stay on longer. It stops by itself after 60 seconds without recognized speech or after 10 minutes, up from 15 seconds and 2 minutes. It also stops, and says why, when the microphone stops sending audio or the panel stays hidden.